A property-management company runs its Claude workloads on Amazon Bedrock, including an agent that enters lease data into a desktop program. The developer already has an agent loop written for the `computer_20251124` tool and asks whether Claude Haiku 5.5 can use it.

On Amazon Bedrock it can. Claude Haiku 5.5 supports computer use through the `computer_toolset_20260801` toolset, and on Amazon Bedrock it also accepts the `computer_20251124` tool when the request sends the `computer-use-2025-11-24` beta header. The developer has two options there:

- Declare the toolset with `{"type": "computer_toolset_20260801"}` and make the request and agent-loop changes for migrating from `computer_20251124`.
- Declare `computer_20251124` and include the `computer-use-2025-11-24` beta header.

Neither route involves `computer_20250124`, the tool that Claude Haiku 4.5 uses. A request to Claude Haiku 5.5 that declares that older tool returns a 400 error.